`thinking` on a `fallbacks` entry may not use the type `between_tools`. That rule is part of server-side fallback, the Claude API beta that retries classifier-refused requests on another model. When a request to Claude Sonnet 5.5 uses `between_tools` and falls back to Claude Sonnet 5, the fallback attempt runs with this setting:

```json
"thinking": {"type": "disabled"}
```

That attempt returns no thinking text.